Worried that a brewery's operations agent will grab the wrong tool from its long list, a developer starts hand-building a router that picks a small subset per request. Anthropic's measurements point to a different problem than the one being solved.

On an earlier model, Anthropic gave an issue-triage agent its own two tools plus real definitions from public MCP servers, up to 502 tools in total. The model never called a wrong tool. Accuracy fell in the same range whether every definition was loaded or the extras were deferred. At that scale, unused definitions cost money, not correctness, because each one is input on every turn of a Claude API conversation.

The platform's remedy for that expense is tool search with deferred loading: mark the extra tools `defer_loading` so they load only when needed, and keep the 3 to 5 most used tools loaded.